**How full a meter is, when it resets and what it covers**

Writers using Marek's manuscript-editing app keep asking how much allowance is left and when it comes back. His app runs on the TypeScript Agent SDK, and so far it shows neither.

Every row in `SDKUsageReport.rate_limits.limits`, part of the structured `/usage` report, carries the answers. `percent` is the share of the window used, from 0 to 100. `resets_at` is an ISO 8601 timestamp for when the window resets, or `null`. The optional `scope` says what a scoped row is for, a `model` or a `surface`, each with the server's `display_name` label.

```typescript
for (const row of report.rate_limits?.limits ?? []) {
  const label =
    row.scope?.model?.display_name ?? row.scope?.surface?.display_name;
  console.log(label, row.percent, row.resets_at);
}
```

`report` is the `usage_report` value from the `/usage` assistant message. Marek hides the reset time when it is `null`. The type is experimental and exported from Agent SDK v0.3.273.